Marcus, a violin teacher, gives one-on-one lessons in Zoom Meetings and wants to see his student's fingering clearly. The student joins from a phone, and Marcus keeps the call in a small window beside his sheet music. The picture never turns sharp.

Both habits work against Group HD, the high-definition option in Zoom Meetings (the meetings product, not the SDK). The HD video resolution guide in the partner-built Zoom plugin for Claude, found in the anthropics/knowledge-work-plugins repository, lists full-screen mode as required and active speaker mode as required, at 720p and at 1080p alike. It also lists no mobile support at either resolution.

Marcus should put the meeting in full screen and use active speaker mode, and the student needs a device other than a phone.